An instructor who teaches deal modeling to new analysts wants a short routine for reading an unfamiliar buyout workbook before anyone types into it.

Anthropic's lbo-model skill, found in the model-builder plugin of its financial-services GitHub repository, gives Claude a template analysis phase for LBO (Leveraged Buyout) models, to be done before any formulas are filled. It has six steps:

1. Map the structure, noting which sections feed into others.
2. Understand the timeline: which columns are which periods, whether there is a "Closing" or "Pro Forma" column, and where projections start.
3. Identify input cells versus formula cells.
4. Read row labels carefully rather than assume, because the labels say what calculation is expected.
5. Check for existing formulas.
6. Note template-specific conventions, such as sign conventions, subtotal structures and separate tabs for different components.